A new platform engineer at a kayak-tour operator asks which certificate objects Argo CD should own for the link between Claude and the trip scheduler. The company brings its own certificate authority (CA), and he has been treating "the certificate Secret" as one thing.

With the Claude Enterprise MCP tunnel stack on Argo CD and your own CA, there are two Secrets. The first is created by the stack's setup component, holds the certificates, and carries the same name as the Argo CD Application. The second is yours and holds the CA.

Don't add the CA's Secret to the Application's manifests. If it lives there, a prune or a cascading delete could remove it. Should the component-created Secret ever be lost, run one full sync with `setup.skip: false`, and then set the value to `true` again.